**Getting a portfolio online with no coding**

A person who doesn't write code can still end up with a portfolio page that represents their work and learn how to put it live on the internet. Claude builds the page and guides the deployment, so neither step calls for programming. Claude Academy covers this as a personal task of about 15 minutes, under the title "Create a custom webpage."